Mei, an IT administrator, looks after two access rules that point at the same service account. The older one carries only `workspace_id`, and the newer one uses `workspace_ids` to cover a research workspace the account has never joined. She asks whether the newer rule needs anything extra.

It does. Both are Claude API federation rules, which bind an external OIDC identity to Anthropic and mint an OAuth access token scoped to one workspace. For a rule enabled through `workspace_ids` or `applies_to_all_workspaces`, the target service account must be a member of the workspace the token is scoped to. The account is implicitly a member of the default workspace, but that does not cover the research workspace, so it needs membership there.

Her older rule is the exception: rules carrying only the legacy `workspace_id` binding do not enforce the membership requirement.